Having a user profile in hand is different from having it approved. Consider a Claude Platform application that starts with no approved profile for Enterprise Frontier Safeguards (EFS). The Claude Console can create or select a profile for the whole application during setup, and Anthropic's approval of it remains something to wait for. The action that triggers the creation or selection is answering **No** to the Console's question about your end users with EFS selected.